`TaskNotificationMessage` in the Python Agent SDK also delivers the results of MCP tool calls that the Claude Code CLI moved to the background. When the CLI does this to a long call, the ordinary tool result for that call contains only a placeholder, and the real result comes later in the notification. The notification's `tool_use_id` field links it back to the call that started the work.